Because dying cells have fewer counts, total counts per cell are expected to correlate negatively with MT%, the share of counts from mitochondrial genes. A cell that is high on both measures is suspicious, and points that stratify vertically may reveal batch effects. Swapping counts for detected genes gives a similar, often weaker correlation that helps find cells with gene detection issues. These are the counts vs MT% and genes vs MT% scatter plots covered in `scverse_qc_guidelines.md`, part of the single-cell-rna-qc skill in Anthropic's bio-research plugin.